At a regional newspaper, Claude searches the photo archive through a connection installed in two places. The certificate expires next week, and the developer's first idea is to update one file on one machine and assume the rest follows.

Renewing your own server certificate for an MCP tunnel in Claude Enterprise covers two files and every install:

1. From your certificate authority (CA), issue a new `tls.crt` and a new `tls.key` that meet the server certificate requirements.
2. Check the certificate, and continue only if it passes.
3. Write both files to each install.
4. Read the `mcp-proxy` log on each install. It shows `TLS certificate reloaded` within 2 minutes of writing the files.

The proxy loads the certificate with no restart. One exception applies on Helm: if the pods are in `Init`, delete them so that they restart, and skip the log check.